Legora, which builds AI-powered legal technology for law firms and in-house legal teams, prioritized two qualities when it evaluated AI models: intelligence and adaptability. Anthropic's customer story explains the requirement behind them. The Legora platform needed a model able to handle complex legal workflows while keeping the flexibility to evolve as client needs changed. Legora selected Claude.